Rasmus owns a camping gear shop and has just received a finished StoreConnect theme from a contractor. He wants a second opinion on it, on the condition that the check leaves the contractor's work exactly as delivered.

The `sc-theme-reviewer` agent in the StoreConnect Agent Skills plugin for Claude meets that condition. It performs a read-only audit of a StoreConnect storefront or theme and changes nothing. The audit runs in a separate context. For its method the agent follows the `storeconnect-theme-review` skill, which holds the check catalog and severity rubric, and it verifies its findings against source. Rasmus ends up with findings to pass back to the contractor and an untouched theme. Implementation work on templates, theme assets or styling is the job of a different agent in the plugin, `sc-theme-developer`.